Teaching assistants liked that a lab-report grader on Claude Haiku 4.5 stored a short account of how each mark was reached. Following the change to Claude Sonnet 5.6, that database column fills with empty strings, although no request fails.

The default differs between the models. Claude Haiku 4.5, Sonnet 4.6, Sonnet 4.5 and Sonnet 4 default to `"summarized"` thinking display. Claude Sonnet 5.6 by default returns `thinking` blocks with a signature and no text, which hides the reasoning as well as the progress updates that the model writes between tool calls.

Code coming from those four models has to request summaries through `display` in the thinking configuration:

```json
"thinking": { "type": "adaptive", "display": "summarized" }
```

With that value, Claude Sonnet 5.6 returns summaries of its reasoning along with the progress updates.